# Review checklist for a social studies differentiation plan

These questions test a teacher plan against the template in `references/social_studies.md`, part of the `k12-lesson-differentiation` skill in Anthropic's k12-teacher-skills repository.

**Is the frame right?** The document has `id: teacher_plan`, stays within 3 pages and is titled "Differentiation Plan: [Lesson Title]". Its order is Learning Objective, Differentiation Overview, Tier Design, Formative Check, Anchor Activity, Flexible Grouping, Why this works (1), Why this works (2), Next Steps.

**Is Tier Design a single `table` block?** Three labeled paragraph stacks fail. Columns should be Below (Group A), At (Group B) and Above (Group C), with rows for Entry point / grounding, Scaffolds / extension, Conferring move and Worksheet tasks. One note-style `callout` follows with a misconception pattern and teacher prompt, limited to 2 sentences per tier that needs one.

**Does the Worksheet tasks row match the printed page?** Claude is told to write it last from each tier's final worksheet, within 40 words per cell. Every printed task should appear in order with its scaffolds, along with tier-only add-ons, the exit ticket, the "If you finish early" task and the Reflect prompt. Reject cells that restate task text, name "on request" supports or dropped organizers, or duplicate another tier.

**Does the mid-lesson checkpoint name a trigger or artifact?** It must occur during sourcing or analysis work, and "Circulate and observe" does not pass. The skill's passing example scans sourcing organizers and models the HAPP frame with a think-aloud before the claim paragraph if fewer than half of students found the author's purpose.

**Are exit ticket criteria specific to the lesson's standard?** Bare Got it / Almost there / Needs re-teaching labels fail. The skill's example separates a claim citing two sources with sourcing reasoning, missing or generic sourcing reasoning, and no independent claim or unattributed citation.